**What does the Model Builder template in Anthropic's financial-services repo actually produce?**

It builds financial models and delivers them as a file artifact. The Model Builder managed-agent template lives in Anthropic's GitHub repository anthropics/financial-services, in the directory `managed-agent-cookbooks/model-builder`, and it covers four kinds of model: discounted cash flow (DCF), leveraged buyout (LBO), 3-statement, and comps (comparable-company analysis). The output of a run is a file: the template's `builder` worker writes the finished model to `./out/model.xlsx`.